**Halting sandboxes on a full disk**

A full disk does not prevent running OpenShell sandboxes from being halted in the openshell-policy reference of anthropics/claude-quickstarts, but it does prevent the stop from being recorded in the ledger. Until that record can be written, the dispatcher goes on serving the affected Claude Managed Agents sessions, and the operator is told so in capital letters. This follows a general rule of the kill switch: a failure in one step leaves the others to run, and the command then says which step failed and exits non-zero. The command is `agentpolicy stop`.